**Free-form per-case data in a hillclimb state.json: which field?**

Use `meta`. The hillclimb state schema (v2) gives each `Example`, meaning one test case in the `examples` array, an optional `meta` object typed `{ [k]: any }`. It is defined as arbitrary sidecar data, so you choose the keys and the values can be of any type, including nested ones.

```json
{
  "id": "q-114",
  "prompt": "Summarize the plot of this short story.",
  "meta": { "author": "dana", "word_limit": 80, "topics": ["fiction", "summary"] },
  "results": { "baseline": [] }
}
```

Leave `meta` out when a case has nothing extra to record. Labels that should drive grouping or filtering in the report belong in `tags` instead, where the first entry clusters rows.